**Briefing: Files and Sharing with Zoom Canvas in Claude**

*Purpose.* The Zoom Canvas listing on the Claude marketplace offers sharing team content as one of its two example uses, the other being updates to project plans. It says that users just describe to Claude what they need. This briefing covers the listed tools whose names concern files and access to them.

*File tools.* Five tools in the listing are named for files in general:

- `canvas_create_file`
- `canvas_delete_file`
- `canvas_file_search`
- `canvas_get_file_metadata`
- `canvas_list_all_file_children`

A further tool, `canvas_get_spec`, also appears in the listing.

*Collaborator tools.* Three names refer to a file's collaborators. They are `canvas_add_file_collaborators`, `canvas_list_file_collaborators` and `canvas_modify_file_collaborator_role`, which carry the verbs add, list and modify.

*General access tools.* A separate pair refers to a file's general access setting. One is `canvas_get_file_general_access_setting` and the other is `canvas_modify_file_general_access_setting`.

*Link to the listing's claims.* The listing states that Claude, when connected to Zoom Canvas, can add collaborators and adjust sharing permissions. The three collaborator tools and the two general access tools are the ones whose names correspond to those statements.